`ZoomVideo.createClient()` creates the Zoom Video SDK client in the Next.js App Router component of the Zoom plugin, a partner-built Claude plugin in Anthropic's knowledge-work-plugins repository. `ZoomVideo` is imported from `@zoom/videosdk`. The call runs inside React's `useEffect`, followed by an awaited `init`, and the effect's cleanup function calls `ZoomVideo.destroyClient()`.

```tsx
useEffect(() => {
  const init = async () => {
    const zmClient = ZoomVideo.createClient();
    await zmClient.init('en-US', 'Global', { patchJsMedia: true });
    setClient(zmClient);
  };
  init();

  return () => {
    ZoomVideo.destroyClient();
  };
}, []);
```